# Code review: `ArtifactInput` values in a TypeScript Agent SDK project

These two inputs target the `Artifact` tool, which publishes local `.html` or `.md` files as hosted pages (artifacts) and lists them. The tool is off by default in Agent SDK sessions, and API-key sessions can't publish.

```typescript
const browse: ArtifactInput = {
  action: "list",
  title: "Dashboard",
  limit: 500,
};

const redeploy: ArtifactInput = {
  file_path: "dashboard.html",
  url: dashboardUrl,
  force: true,
  contract: "latest",
};
```

**`title` in `browse`.** A list call accepts `limit` and `scope` and nothing else, so remove it.

**Missing `scope`.** The goal is to include pages that colleagues shared. Left unset, `scope` is `"mine"` and returns only what the user owns. Use `"shared"` for artifacts shared by other people, or `"all"` for both groups.

**`limit: 500`.** The valid range runs from 1 to 200, and going past 50 requires Agent SDK v0.3.292 or later. Dropping the field altogether yields at most 25 artifacts.

**`force: true` on a routine redeploy.** This throws away any newer version that another session published. The normal path needs no flag: a conflicting publish fails and hands back the newer content, and Claude merges onto that content or re-reads the artifact before publishing again. Reserve `force` for an explicit user request to discard the newer version.

**`contract: "latest"`.** `contract` is the runtime version the page runs against and needs Agent SDK v0.3.235 or later. `"latest"` upgrades it, which a content edit doesn't call for. Omit the field to stay on the current version, or name a specific version to pin or roll back.

```typescript
const browse: ArtifactInput = { action: "list", scope: "all", limit: 50 };

const redeploy: ArtifactInput = {
  file_path: "dashboard.html",
  url: dashboardUrl,
};
```